The absence of a 400 error doesn't prove that a Claude Haiku 5.5 thinking block was still valid. When the `system` prompt, the `tools`, or an earlier message changes ahead of a block of the model's reasoning, the Claude API may respond with a 400 error or may respond without one. Error handling that watches only for the 400 covers just one of two cases, so both need to be detected and handled. The check that such a request fails is called the prefix check.